Lena's provisioning script for Claude Code sessions returns status 2 on every error. After a brief cloud outage, several sessions stay blocked although the platform has recovered.

The `spawn-runner` hook in Claude Code self-hosted environments (public beta on Team and Enterprise plans) follows an exit-code contract:

- **Exit 0** means the workload was submitted.
- **Exit 1**, or still running when `--hook-timeout` ends, is a retryable failure. The session backs off and is re-offered. After 10 failed requests in a row, it is blocked as it is after exit 2 or higher.
- **Exit 2 or higher** is non-retryable. The session can't spawn again until a user sends it a new message or an Owner selects **Retry** on it in the environment's **Activity** tab.

Lena changes temporary errors to exit 1 and asks an Owner to select **Retry** on the blocked sessions.